**Finding which prompts and models cause refusals**

To learn where Claude API refusals come from, a developer keeps a log entry for every response whose `stop_reason` is `refusal`. Two values belong in each entry: the refusal category and the model. With those records, patterns by prompt and by model become visible. The model is read from `model`. The category is read from `stop_details.category`, which Go and C# code writes as `StopDetails.Category` and which PHP and Java code writes as `stopDetails.category`.